After hearing that enum schemas in the Model Context Protocol (MCP) were reworked, a hobbyist worries about his small server, which asks the user to pick one color from three plain words. He wonders whether it needs rewriting.

Under SEP-1330, created 2025-08-11, it does not. The single-select enum without titles, used in elicitation (asking the user for input), is marked as having no change:

```json
{
  "type": "string",
  "title": "Color Selection",
  "description": "Choose your favorite color",
  "enum": ["Red", "Green", "Blue"],
  "default": "Green"
}
```

The proposal names this shape `UntitledSingleSelectEnumSchema`. It uses the JSON Schema keyword `enum` and is the simpler option when the values are readable enough to display as they are. SEP-1330 is Final and kept for the record, so any later changes appear only in the current MCP specification and its changelog.